To see how much Zoom API quota is left, a client can read the headers of any response. The requests remaining in the current window are in `X-RateLimit-Remaining`, and the window's maximum is in `X-RateLimit-Limit`. Whether the limit is per-second (`QPS`) or daily (`Daily-limit`) is stated by `X-RateLimit-Type`. The endpoint's class, one of Light, Medium, Heavy or Resource-intensive, is in `X-RateLimit-Category`. The rate-limits reference of the Zoom Plugin, a partner-built Claude plugin, says every response includes all four.